**I'm new to the Claude Plugins API and building the URL for removing an installation setting. What goes in the two placeholders? Can I use the group's name?**

The Remove Plugin Installation Setting endpoint (`DELETE /v1/organizations/plugins/{plugin_id}/installation_settings/{target}`, for Claude Enterprise organizations without HIPAA readiness enabled) has two string path parameters. `plugin_id` is the Plugin's ID, which starts with `plugin_`. `target` says whose setting to remove and takes one of two forms: the literal word `organization` for the Plugin's organization-wide setting, or an RBAC Group's ID, which starts with `rbac_group_`, for that group's own setting. So a group is identified by its ID rather than its name. For the organization-wide case, the path looks like this:

```
/v1/organizations/plugins/plugin_01JyHfbRkZvD1gW7oTqXc3Ne/installation_settings/organization
```